Hiroshi, a data engineer at a shipping firm, manages an agent on Amazon Bedrock through Terraform. A colleague tightened one custom tool's approval rule by hand, and Hiroshi is now about to reorder the tools in the file. The plan says only "(known after apply)" beside that tool, and he isn't sure what will happen to the rule.

He would lose it. On the Anthropic Terraform provider's `anthropic_beta_bedrock_agent`, the service fills in a custom tool's `permission_policy` when the configuration leaves it out. If such a tool is edited or moved, a policy set outside Terraform is lost, and the plan gives no more warning than "(known after apply)".

Since version 0.2.0 the tool accepts the policy directly, so Hiroshi can write it in the configuration before touching the tool:

```hcl
permission_policy = { always_ask = {} }
```